**Decision guide: administering an organization with the Anthropic CLI**

Administrators who use `ant`, the Anthropic CLI, can match each task to the release that first covered it.

| Task | Release | Date |
|---|---|---|
| Call Organization API endpoints | 1.27.0 added support | 2026-08-26 |
| Rely on those endpoints as generally available (GA) | 1.37.0 recorded them as GA | 2026-09-30 |
| List spend limits | 1.38.0 added the endpoint | 2026-09-30 |
| Sign in with the `org:admin` scope | 1.39.0 added `ant auth login --admin` | 2026-10-07 |
| Work with and test telemetry destinations | 1.41.0 added both | 2026-10-14 |

**If your work is reporting or access control,** look to 1.37.0. It extended the Admin API with Claude Enterprise analytics, spend limits, RBAC (role-based access control) groups and roles, and per-user usage and cost reports.

**If you manage plugins,** 1.37.0 is also the starting point. It added Plugins and Plugin Marketplaces to the Admin API and allowed a plugin's org-wide installation setting to be removed.

**If you script spend limit lists,** handle the `organization_type_not_supported` error, which 1.41.0 added to those lists.

**If you need telemetry,** separate two features that shipped together in 1.41.0. Telemetry destinations belong to the Admin API and came with a test endpoint. Support for them outside beta followed in 2.21.0 (2026-12-16). OpenTelemetry tracing is a client feature of the CLI and is switched on through the environment. Spans are exported once `OTEL_EXPORTER_OTLP_ENDPOINT` or `OTEL_EXPORTER_OTLP_TRACES_ENDPOINT` is set, and with neither variable present tracing is off.